# How to write a custom component for the Claude Agent SDK email agent demo

The email agent in the anthropics/claude-agent-sdk-demos repository has a UI State and Components Specification, written for TypeScript and React. In it, a component is a React file that draws a piece of UI state (persistent, structured data kept in a database) inside the chat interface. These steps follow that design.

**1. Create the file.** Put a `.tsx` file in `agent/custom_scripts/components/`, where files such as `spending-chart.tsx`, `package-timeline.tsx` and `task-kanban.tsx` live. A second directory, `client/components/custom/`, is for dynamically loaded components.

**2. Export `config`.** Type it as `ComponentTemplate` and give it an `id`, `name`, `description` and `stateId`. The last field says which UI state the component uses.

**3. Export `Component`.** Import the state's type and pass it to `ComponentProps`, so the component is a `React.FC<ComponentProps<StateType>>`. Two props arrive: `state`, which is the whole state object, and `onAction`.

**4. Wire up interactive elements.** Call `onAction` with the name of an action and an object of parameters.

```typescript
import { ComponentTemplate } from '../../types';
import React from 'react';
import { FinancialDashboardState } from '../ui-states/financial-dashboard';

export const config: ComponentTemplate = {
  id: "spending_chart",
  name: "Spending Chart",
  description: "Visualizes expenses over time by category",
  stateId: "financial_dashboard"
};

export const Component: React.FC<ComponentProps<FinancialDashboardState>> = ({
  state,
  onAction
}) => {
  const { categories } = state;

  const handleCategoryClick = (category: string) => {
    onAction('filter_by_category', { category });
  };

  return (
    <div className="categories">
      {Object.entries(categories).map(([name, data]) => (
        <button key={name} onClick={() => handleCategoryClick(name)}>
          {name}: ${data.total}
        </button>
      ))}
    </div>
  );
};
```

Because `state` holds the entire financial dashboard, the component destructures only the part it displays, here `categories`. Clicking a category button triggers the `filter_by_category` action with the clicked category as its parameter.